The CLI skills in the Parallel plugin for Claude extend it beyond web search and page reading. According to the plugin's marketplace listing, these command-line skills add three capabilities: data enrichment, FindAll and web monitoring. The listing presents them as tools for company research and market research.